**Q: I'm new to Claude and haven't written any instructions yet. Is there something ready-made for month-end close work?**

Yes, add the Finance plugin for Claude. It comes with methods for variance analysis, reconciliation, journal entries, and other close tasks, so Claude has an approach before you write anything yourself. Each method is packaged as a skill, meaning a written procedure Claude follows for a single task. With the plugin added, you can call a skill in any chat by typing `/` followed by its name, for example:

```
/reconciliation
```

If your team does things its own way, customize the plugin so its skills follow your process.